"Send Raw Audio" is a Windows Video SDK example in the Zoom plugin, which lives under `partner-built/zoom-plugin` in Anthropic's knowledge-work-plugins GitHub repository. It supplies complete C++ code for sending custom audio into a session as a virtual microphone, meaning a software audio source that participants hear. The example points to `VSDK_sendRawAudio`, in Zoom's videosdk-windows-rawdata-sample GitHub repository, as the official sample.